**Q: I'm new to the Claude API. Halfway through a chat, my app sometimes needs to tell the model something, like "the user switched to brief mode." That isn't really the user talking. Where does it go?**

Use a mid-conversation system message: an entry with the `system` role that you append to the `messages[]` array.

```json
{"role": "system", "content": "..."}
```

It carries operator instructions, meaning directions from your application, that arrive after the conversation has begun. A mode switch like yours is one case; updated context and dynamically injected state are others.

No beta header is required, but support depends on the model and platform. Claude Opus 5.6 and Claude Haiku 5.5 are among the supported models, and Claude Sonnet 5 is not.